A developer on the Claude API who wants Claude to keep replying while a build runs for minutes has 14 models to choose from. Claude Haiku 5.5 is the single Haiku option. Sonnet offers Claude Sonnet 5, 5.5, and 5.6, and Opus offers Claude Opus 4.8, 5, 5.5, and 5.6. Claude Fable and Claude Mythos are each covered in versions 5, 5.1, and 5.2. These are the models that support async tools, the Messages API feature built on `tool_result` blocks with `status: "running"`.